A string shaped like `abcd1234.tunnel.anthropic.com` and another that begins `eyJ` are the two values that the quickstart deployment of an MCP tunnel (Claude Platform, research preview) needs from the Claude Console. The first is the Domain. The second is the Token, revealed by the eye icon. On Windows, the quickstart stores them with PowerShell:

```powershell
$env:TUNNEL_DOMAIN = "YOUR_TUNNEL_DOMAIN_HERE"
$env:TUNNEL_TOKEN  = "eyJ..."
```

To find them, open the newly created tunnel and look in its **Connection** section.